A property-management firm uses a Claude-based tenant-messaging product and holds its own Amazon S3 bucket. Its engineer spots `arn:aws:iam::804820989669:root` as the principal in two trust policies and worries that anything in that account can step in.

In the Enterprise Frontier Safeguards (EFS) customer-held bucket template, conditions narrow that principal. A trust policy states who may assume an IAM role. The transcripts role admits only Anthropic roles in account 804820989669 matching `anthropic-storage-broker-*`, and the review role admits only those matching `anthropic-review-broker-*`. The review role's ARN conditions read:

```yaml
ArnLike: {"aws:PrincipalArn": "arn:aws:iam::804820989669:role/anthropic-review-broker-*"}
ArnNotLike: {"aws:PrincipalArn": "arn:aws:iam::804820989669:role/*/*"}
```

The second line, present on both roles, excludes roles under a path. To assume either role, the caller must also match Anthropic's AWS organization ID (`aws:PrincipalOrgID`), present the external ID (`sts:ExternalId`), and set a source identity from the role's allowed list, such as `anthropic-efs-transcripts` or `anthropic-efs-review-cases`.